"Measure what matters" is Phase 8 of the agent implementation workflow in Anthropic's "Zero Trust for AI Agents" guide. It argues that when agentic systems run as black boxes, a team cannot determine whether they are delivering intended outcomes or have been compromised and are serving attacker objectives. Visibility, in the guide's sense, has three elements: seeing what agents do, understanding why they do it, and getting that information quickly enough to act on it.